# How a request is tied to a customer under Enterprise Frontier Safeguards

A platform that offers Enterprise Frontier Safeguards (EFS) on Claude Platform serves many customers, and the user profile is what distinguishes one customer from another. Onboarding asks Anthropic to approve that profile for EFS, and the platform stores the profile's ID with its customer record. The ID then appears in two places: on outgoing requests and in the platform's own log.

**Outgoing requests.** Once a customer is onboarded, every request made for them carries the ID in a header and travels through the workspace appropriate for that request:

```http
anthropic-user-profile-id: <the customer's user profile ID>
```

A platform onboarding its first customer should verify the setup before any real request goes out.

**Test traffic counts as the customer's.** When the platform holds the bucket, verification means sending test requests with the customer's user profile ID through the workspace with EFS on. Anthropic attributes those requests to that customer, which is why the test content should be harmless.

**The log.** Whenever a response has a message ID of the form `msg_...`, the platform should record that ID next to the user profile ID. These pairs can help it trace Safety Cases and Access Transparency records back to a particular customer.

**The exception.** Requests that the platform makes for its own use belong to no customer. They go through the platform's internal organization, and they carry no user profile ID.